A scheduled job that checks Anthropic's beta Access Transparency transparency log has to receive its Compliance Access Key through the environment, since the verifier will not take the key from a command-line flag or a file. With Go 1.27 or later available, three commands get the job going. Replace the placeholders with your key and the organization UUID shown in the Claude Console:

```bash
go install github.com/anthropics/axt-verify/cmd/axt-verify@latest
export ANTHROPIC_COMPLIANCE_ACCESS_KEY="<your Compliance Access Key>"
axt-verify --org <org UUID> --state /var/lib/axt-verify/<org UUID>.state run
```

The variable `axt-verify` looks for is `ANTHROPIC_COMPLIANCE_ACCESS_KEY`.